**I assumed voice chats with Claude were separate from my normal allowance. If I'm getting close to my limit, can I switch to talking to save it?**

No, switching won't save anything. Conversations held in Claude's voice mode, where you speak and Claude answers aloud, count toward the regular usage limits of your subscription plan. Voice mode is offered on Free, Pro, Max, Ultra, Team, and Enterprise, and whichever plan you're on, your spoken conversations are counted against that plan's usual limits. If you're nearly out of usage, expect a voice conversation to use up more of it.